**Reading the first text block of a Messages API response in Python**

`next(block.text for block in response.content if block.type == "text")` pulls the summary out of a Claude Messages API response in Python legal summarization code. The expression walks through the content blocks in `response.content`, keeps those whose `type` equals `"text"`, and yields the `text` of the first match. It selects by block type instead of by position in the list.

```python
response = client.messages.create(
    model="claude-opus-5-6",
    max_tokens=16000,
    messages=[{"role": "user", "content": prompt}],
)
summary = next(block.text for block in response.content if block.type == "text")
```